Re-read, then retry: that is the recovery when an update to a Claude Managed Agents memory store (public beta, text files kept across sessions) fails on a mismatched `content_sha256` precondition. In the Python SDK, fetch the memory again with `client.beta.memory_stores.memories.retrieve`, reapply the edit to the fresh content, and call `memories.update` with the new `content_sha256`. The response that calls for this handling has status `409` and the error `memory_precondition_failed_error`.